A cache miss after a settings change does not by itself mean that thinking blocks have gone invalid on Claude models with preserved thinking. Some Claude API changes can invalidate the prompt cache and leave thinking blocks usable. Adjusting the effort level is one. The other is changing the tool choice setting, which a Go or C# developer writes as `ToolChoice`, a Java or PHP developer as `toolChoice`, and the API itself as `tool_choice`.